**Extending Claude for a particular task or domain**

Someone who wants Claude to deal better with one kind of task or one field can write custom instructions for it and put them in a SKILL.md file. Instructions packaged this way are called Skills. Anthropic described them in these terms on November 19, 2025, in an article for the Claude apps titled "How to create Skills: Key steps, limitations, and examples."